**If the owner deletes the project in Claude rather than me using the Compliance API, does that guarantee everything's gone?**

No. When a delete of a project in the new projects experience is refused with the 409 about "sessions attached to it that this API cannot delete", the owner can in most cases delete the project in Claude instead, but that delete can also leave some sessions.

The API route needs the cause removed first, since resending returns the same 409 until then. For a thread connected to the owner's computer, the owner disconnects the computer from the thread in Claude, resolves the thread, or deletes it. You then resend `DELETE /v1/compliance/apps/projects/{project_id}`.

If neither route works, contact your Anthropic representative and include the `request-id` response header.